# Design note: protecting `/workspace` around a database restore

Sessions on a self-hosted Claude Managed Agents server can lose their `/workspace` files when sandboxes start after a restore. Two measures address different sessions.

**Copying** covers sessions archived during the recovery and sessions newer than the backup. Both lose their files once sandboxes start, so the copy comes first.

**A temporary retention value of `0`** covers idle sessions. The setting is `CMA_SANDBOX_WORKSPACE_KEEP` in `.env` on Docker Compose and `dispatcher.retentionDays` in each sandbox values file on Kubernetes. Write `0` into the files of the release being started, adding the line where it is absent.

The usual value is recorded beforehand so that it can be reinstated. Several cases change what gets recorded:

| Situation | Value to note |
|---|---|
| Rolling back | The one in the newer release's `.env`, or from `helm get values <release> --namespace <namespace>` per sandbox chart release, as old files can omit it or be outdated |
| A temporary `0` from a pause, rollback, or restore | The value that preceded it |
| Value not found | `0`, unless you're sure that nobody set one |
| Variable exported in a terminal | The exported value, which overrides `.env`; also unset it in the terminal that starts the stack |

The `0` stays until your usual limit has elapsed since the restore, and on some older releases until the next upgrade too. Sessions idle for longer than the limit lose `/workspace` when the value returns, so reset the idle time of unpaused sessions first. With nothing noted, delete the setting from `.env` to get the default. Kubernetes already defaults to `0`, which can remain.